**I assumed each Agent Skill works in isolation, so a complicated workflow would need one giant skill. Is that how it goes?**

That assumption is mistaken. Agent Skills, the modular capability packages that give agents specialized knowledge, workflows and tool integrations, are composable. Anthropic's guide "Building effective AI agents" says Skills can work together on complex tasks and invoke other skills as needed. In its example, a compliance skill might call a document analysis skill, which in turn uses a specialized extraction skill. The guide says this composability enables sophisticated workflows and lets you build hierarchies of capability without creating monolithic implementations.